**Is the compliance `state` a boolean?**

*My parser expects `state` to be true or false, or maybe a string like "enabled", and it chokes on the Claude API's compliance settings response. What does the JSON really look like?*

It's neither a boolean nor a plain string. In the response from `GET /v1/organizations/compliance_settings`, a beta organization endpoint, both `state` and `access_transparency` are objects with a `type` key. Here is an example 200 response:

```json
{
  "state": {
    "type": "enabled"
  },
  "type": "compliance_settings",
  "access_transparency": {
    "type": "disabled"
  }
}
```

Read `state.type` for the Compliance API's status and `access_transparency.type` for Access Transparency. The second field may be missing, since it is returned only when the request sends `anthropic-beta: efs-2026-10-01` and Access Transparency is available to the organization.